**Can I add a text note next to my tool result in programmatic tool calling?**

Quick one. I'm using programmatic tool calling on the Claude API from Go (`AllowedCallers` plus `CodeExecutionTool20260120Param`). When I return the result of a pending call, I'd like to tack on a text block such as "please keep the summary short" in the same user message. Is that fine?

**Answer:** No. When a request answers a pending programmatic tool call, its user message may hold `tool_result` blocks and nothing else. A `tool_result` block is the content block that carries your tool's output back, and a text block beside it breaks the rule, so leave the note out of that message. The same request also has to pass the container id, which the Anthropic Go SDK takes as `anthropic.MessageCreateParamsContainerUnion{OfString: anthropic.String(id)}`.